After a latency search that measured model, effort and thinking together, the developer of a Claude-powered code review bot has settled on a model and an `effort` level. She still suspects that the long system prompt could be reworded for faster answers, and she wonders whether her earlier eval loop has any use left.

That loop is a hill-climb: run a fixed eval, read the failures, make one change, run again. It keeps two jobs in latency work. The first is its saved state, the on-disk record of rounds that survives interruptions and shows what was tried. The second is climbing prompt-text changes, which begins once the latency search has fixed the model and effort. She leaves those two settings alone and spends each round on one edit to the prompt.